Status `503` that keeps coming back on a Bundle's repositories has a GitHub-side cause to rule out. With the Claude Tag API (beta, Claude Enterprise organizations only), stop retrying and confirm that none of the GitHub organizations in the Bundle blocks Claude's GitHub App, for example through an IP allowlist. The other known cause of a lasting `503` is data storage outside the US, which affects requests that add or update something in a Bundle. Contact support when neither explanation applies.